Before committing her news-digest app to Claude, a Swift developer wants to watch a real reply stream in, ideally one that draws on the web. She has been stitching snippets into a throwaway project.

A finished program already exists. The repository for Claude for Foundation Models, the beta package that makes Claude a server-side model in Apple's Foundation Models framework, is at github.com/anthropics/ClaudeForFoundationModels and contains `Examples/ClaudeExample`. This is a command-line target she can run, and it streams one chat turn to the terminal. Adding the `--search` flag switches on server-side web search for that turn, so she can compare runs with and without it. The example has one host requirement: the Mac running it must be on macOS 27, which is in beta.